A developer building a study assistant for history students has answers coming back from Claude, but the references sit in structured data that students never see. She wants little bracketed numbers after each supported claim, the way an academic paper shows them.

The Claude API citations feature returns that data, and the Claude Cookbook's Citations notebook includes a Python helper, `visualize_citations(response)`, that turns it into numbered references. The helper loops over `response.content`, handles blocks whose `type` is `"text"`, and appends a marker such as ` [1]` when the block's `citations` attribute exists and is non-empty. A simplified version of that loop:

```python
formatted_text = ""
counter = 1
for content in response.content:
    if content.type == "text":
        text = content.text
        if hasattr(content, "citations") and content.citations:
            for citation in content.citations:
                text += f" [{counter}]"
                counter += 1
        formatted_text += text
```

The full helper also sorts citations and reuses numbers for repeats. Citations work on all current Claude models; the notebook uses `claude-sonnet-5-5`.